At a mid-sized software firm, engineers work in Claude Code, the operations group uses Cowork, and most other employees chat with Claude. Devraj, the IT administrator, has been asked whether the company's prompt policy can be enforced in all of these products, and whether the capability is released or still in testing.

The answer is inference hooks, which route each prompt to a server the organization hosts for an allow or deny decision before Claude responds. Inference hooks are generally available to Enterprise plans. Their coverage includes Claude, Claude Code, Cowork, and all other Claude Enterprise products, so Devraj's engineers, operations staff, and chat users all fall within it. To get started he needs an Owner or Primary Owner, since those roles turn the feature on and manage it.